**Q: I've gone through every listed cause for my MCP connector's error in Claude (DNS, firewall, redirects) and honestly none of them fit. I'm out of ideas. Should I just contact Anthropic now?**

There is one step to take first. When none of the documented causes explain the error that Claude shows for your MCP server on claude.ai or in the desktop app, run the diagnostic checklist in Anthropic's connector troubleshooting guide. If the failure is still unexplained after that, report the problem to Anthropic and include the reference ID from the error. Copy that ID down when the message appears so that you have it ready. The order for the server's developer is: documented causes, then the checklist, then the report with the reference ID.